The onboarding log at a catering-quote software company shows the same line three days running: status 400 when pointing a banquet hall's account at the hall's own bucket. The developer suspects a malformed request.

The company serves Claude to clients through Enterprise Frontier Safeguards (EFS), a beta feature (Preview on Google Cloud), on Claude Models on Google Cloud (Google managed). It sets a client-held key or bucket on that client's user profile with the data controls API, which is also in beta.

Two preconditions gate that call. The end customer, here the banquet hall, must prove that it owns the Google Cloud project holding the key or bucket. Anthropic must also approve the end customer. While either is outstanding, setting the key or bucket returns a 400 error, so the developer checks on both conditions before rewriting the request.